Nkechi looks after the build pipeline for a mobile app team. She is weighing whether security checks on new code should happen in the team's automated builds or on each developer's laptop before anything is saved to version control.

With the Claude Security plugin for Claude Code, which is in beta, she does not have to choose one place. Its Scan Changes option, which analyzes a pull request, a single commit, or the changes on a branch, can be run in CI (continuous integration, the team's automated pipeline) or locally before committing code.

A developer working locally runs `/claude-security` and chooses Scan Changes before the commit, while Nkechi can also run Scan Changes in CI.